**`POST /v1/dreams` (Create a Dream)**

`POST /v1/dreams` is the endpoint that creates a dream in the Claude API's beta Dreams feature. A dream is an asynchronous job that uses past sessions to produce a reorganized version of a memory store. The call starts the job and returns the dream itself, which the caller then polls for the result.

```
POST /v1/dreams
```